Consultancies subscribe to a research workspace where staff give Claude any task and read its full reply. The vendor plans to offer Enterprise Frontier Safeguards (EFS) and hopes to check a few large accounts, then switch it on for everyone else.

A spot check doesn't satisfy the rule on Claude Platform. The workspace is a promptable offering, meaning end customers (the vendor's own customers) give Claude open-ended instructions and get open-ended output. Because they have something close to general API access and decide what Claude is used for, each end customer has to be eligible for EFS at the time the vendor first serves them with EFS. The same rule applies to eligibility for zero data retention (ZDR), which is offered on certain models. The vendor therefore needs to confirm eligibility account by account before each one's first service under EFS or ZDR.